A freelance developer is quoting a Windows app for a language school. The client wants captions, saved lessons and shared slides, and he would like worked code for each feature before estimating.

For the Zoom Video SDK for Windows, the video-sdk/windows skill in the partner-built Zoom plugin for Claude (anthropics/knowledge-work-plugins) includes ten example guides in its `examples/` folder:

- `session-join-pattern.md` shows JWT auth plus session join.
- `video-rendering.md` shows Canvas API video display.
- `screen-share-subscription.md` covers viewing remote screen shares, which differs from video.
- `raw-video-capture.md` captures YUV420 frames.
- `raw-audio-capture.md` captures PCM audio.
- `send-raw-video.md` injects custom video as a virtual camera.
- `send-raw-audio.md` injects custom audio as a virtual mic.
- `cloud-recording.md` covers cloud recording control.
- `command-channel.md` covers custom command messaging.
- `transcription.md` covers live transcription and captions.

The school's three requests match the transcription, cloud recording and screen share guides.